**An extra name in the session's tool list**

Grace, a QA engineer, has a test that compares the tools reported at the start of an agent session with a saved list. The test began failing with one additional entry after a colleague asked the agent to return JSON matching a schema.

The new entry is expected with structured outputs in the Claude Agent SDK. When `output_format` is set in Python, or `outputFormat` in TypeScript, Claude Code adds a tool named `StructuredOutput` to the session. The system init message, a message in the stream with a `tools` array, lists `StructuredOutput` in that array. The agent calls this tool to hand back its answer, and the developer doesn't define it. Grace adds `StructuredOutput` to the saved list for queries that set an output format, and the test passes on those runs again.